`typeId` is not a rollup rule filter in TRES Finance, according to the `tres-rollup-review` skill in the TRES Finance plugin for Claude Code. `type_id` is the rollup rule's id only when paired with `type_In: ["rollup", "rollup_fee"]`; on other types it means something else entirely. Inspecting what an existing rule produced requires both filters, never `typeId` alone:

```
type_In: ["rollup","rollup_fee"], typeId: "<rule_id>"
```

Nor is `typeId` the on-chain hash of a sub-transaction. That is `tx.identifier`, sub-selected as `tx { identifier }`.